A ski-resort chat widget's TypeScript server was given `credentials` last season, but nobody removed the older `apiKey` option. On `@anthropic-ai/sdk` v0 the client sent the API key and ignored `credentials`. On v1 (Claude API version `2026-10-21`) the same line fails.

A v1 client takes one of `apiKey`, `authToken`, `credentials`, `config`, or `profile`. Two or more in `new Anthropic()`, or in one `withOptions()` call, throw a `TypeError`, though `null` and `undefined` don't count.

```typescript
// Throws a TypeError in v1
const client = new Anthropic({ apiKey, credentials });

// Works
const client = new Anthropic({ credentials });
```

Copying a client is simpler as well. A credential passed to `withOptions` replaces the one held by the copied client, so `client.withOptions({ authToken })` no longer needs `apiKey: null` beside it.